It is late at night and an on-call engineer needs the newest lines that her web service has written to Datadog. The datadog-api skill's reference in Anthropic's claude-tag-plugins repository lists `POST /api/v2/logs/events/search` for searching raw logs, with this body outline:

```
{"filter":{"query","from","to","indexes":["main"]},"sort":"-timestamp","page":{"limit":50,"cursor":"..."}}
```

She supplies values for `query`, `from` and `to` inside `filter`, names the indexes to search, sets `sort` to a value such as `-timestamp`, and pages with `limit` and `cursor`. The same search is available without a body through `GET /api/v2/logs/events`, using `filter[query]`, `filter[from]`, `filter[to]`, `sort`, `page[cursor]` and `page[limit]`; bracketed params need `curl -g` or percent-encoding. When she is unsure which indexes exist, `GET /api/v1/logs/config/indexes` lists the log indexes with their retention and filters.